**`query()` with a session store: reading the result**

`query()`, exported by `@anthropic-ai/claude-agent-sdk` in the Claude Agent SDK for TypeScript, yields messages that a `for await` loop can consume. The session-store examples pass it a prompt plus a `sessionStore` option, where `store` is an adapter that persists transcripts, such as the reference S3, Redis or Postgres one. The loop prints `message.result` only for a message whose `type` is `'result'` and whose `subtype` is `'success'`.

```typescript
import { query } from '@anthropic-ai/claude-agent-sdk'

for await (const message of query({
  prompt: 'Hello!',
  options: { sessionStore: store },
})) {
  if (message.type === 'result' && message.subtype === 'success') {
    console.log(message.result)
  }
}
```